**Where the recommended values come from**

A control status such as `passed`, `exceeds_baseline` or `review` compares an organization's current value with a recommended value. Readers of the Claude Compliance API security posture response (`GET /v1/compliance/organizations/{organization_id}/security_posture`) may ask which baseline supplies those recommendations. The answer is the same for all organizations: they are the values of the standard profile, and each organization is rated under that one profile.